A bare JSON array as a tool's `structuredContent`, with no enclosing object, is first allowed by revision 2026-07-28 of the Model Context Protocol (MCP); earlier revisions do not permit it. The example Rust weather server built on the `rmcp` crate uses this form for its list of weather alerts, where each element is an `Alert` struct. The `get_alerts` tool gets the array shape by naming a vector, `Vec<Alert>`, as the type of its output schema in the `#[tool]` attribute:

```rust
output_schema = schema_for_output::<Vec<Alert>>()
```